Kwame is the only infrastructure engineer at a small analytics firm, and he avoids managing servers whenever he can. He plans to wrap the company's Claude Code sign-in service in a function that wakes on each request.

The Claude apps gateway can't run that way. It is a long-running HTTP server, so Lambda and Cloud Functions don't work as hosts.

Cloud Run is the serverless option that does work, on one condition. Kwame has to keep an instance alive by setting:

```yaml
min-instances: 1
```

The setting avoids cold OIDC discovery. OIDC (OpenID Connect) is the protocol that the gateway uses with the firm's identity provider, and without a warm instance the first request would meet a cold discovery step. With `min-instances: 1` in place, Kwame can host the Claude apps gateway on Cloud Run.